Having everything in stock does not help someone who doesn't know which items to buy or how to use them. Anthropic applies this idea to Claude in "Extending Claude's capabilities with skills and MCP servers" (December 19, 2025): lacking the context a skill provides, Claude must guess at the user's wishes, whereas a skill lets it follow the user's playbook. The article's comparison casts the Model Context Protocol (MCP) as access to a hardware store's aisles and a skill as the employee who guides the repair, identifies the supplies and demonstrates technique.